**`BetaSelfHostedWorkListResponse`**

`BetaSelfHostedWorkListResponse` is the object returned by the Claude API's beta List Work Items endpoint, `GET /v1/environments/{environment_id}/work`. It has two fields. `data` is the list of work items, typed as an array of `BetaSelfHostedWork`. `next_page` is a string or null, and it carries the opaque cursor for fetching the next page of results in the endpoint's cursor-based pagination.